# First week as administrator of a Claude Platform deployment

You have inherited responsibility for several teams' Claude applications. Four questions tend to arrive early, and each has a matching part of the platform.

**"Which APIs are meant for my role?"** Administration and governance on Claude Platform are served by three APIs: the Admin API, the Usage and Cost Analytics API and the Compliance API.

**"Which models can teams use, and with what limits?"** A script can answer this. For every available model, the Models API reports `max_input_tokens`, `max_tokens` and a `capabilities` object that tells you what the model supports. Point developers to it when they need to discover capabilities programmatically.

**"Where does our processing happen, and where is data kept?"** These are two questions, and data residency gives each its own control. Inference geo is about where model inference runs. Workspace geo is about where data is stored at rest. Write down both values when you describe a deployment, because one does not describe the other's subject.

**"Can our monitoring see what the API is doing?"** API tracing makes the Claude API send OpenTelemetry spans to your observability platform, covering each model request and each tool use that the API runs. It is one of two span origins on the platform, the other being the Anthropic SDK inside the application. Between them, OpenTelemetry tracing extends to Messages API requests, tool uses and Managed Agents sessions.